Suppose an administrator at a Claude Enterprise organization reaches for an Admin API key and the Claude Code Analytics API to see the Claude Code activity of claude.ai users. That pairing is not the one that reports those users. Their activity comes from another interface, authenticated with an Analytics API key in place of the Admin API key: the Claude Enterprise Analytics API.